**How an MCP server sends a log message to a client**

Log messages in the Model Context Protocol (MCP) travel from server to client as JSON-RPC notifications, which are messages that expect no response. Such a message has `jsonrpc: "2.0"`, the method `notifications/message`, and a params object of type `LoggingMessageNotificationParams` that cannot be omitted. Protocol version 2026-07-28 marks this mechanism as deprecated. In the schema, the notification is named `LoggingMessageNotification`.

```json
{
  "jsonrpc": "2.0",
  "method": "notifications/message",
  "params": {
    "level": "error",
    "data": "Connection failed"
  }
}
```